Tracing a claim in Claude's answer back to a fetched text page is possible once the web fetch tool has `"citations": {"enabled": true}`. A text block in the response then can hold a `citations` array. An entry identifies the document with `document_index` and `document_title`, marks the passage with `start_char_index` and `end_char_index`, and quotes it in `cited_text`. For a fetched text document, the entry's `type` is `char_location`.